When the claude-agent-sdk-demos research agent reports on a checked statement, the top of the report shows the original claim, then a verdict, then a confidence level. The verdict is TRUE, FALSE, PARTIALLY TRUE, MISLEADING or UNVERIFIABLE, and the confidence is HIGH, MEDIUM or LOW. These three fields, labeled `Claim:`, `Verdict:` and `Confidence:`, form the header of the FACT CHECK REPORT template in the `/fact-check` command.